The Clear Street Studio connector for Claude has one stated requirement: a Clear Street Studio login with AI connector access enabled. Having a login is therefore only part of the condition, because that access setting must also be on. The connector's marketplace listing tells users to contact their Clear Street representative to turn it on.